A developer at a large company works with several internal MCP servers behind the corporate identity provider (IdP), and she would like to sign in once for all of them.

`mcpdo`, the experimental MCP Inspector connection client, supports enterprise-managed authorization (EMA). One sign-in to the IdP lets later connections to EMA servers go through silently:

```bash
mcpdo auth/ema-login
mcpdo connect my-server --ema
mcpdo auth/ema-status
mcpdo auth/ema-logout
```

The `--ema` flag makes `mcpdo` treat a catalog entry as enterprise-managed for that one connect, overriding the entry's `oauth.enterpriseManaged` setting. It relies on the OAuth client ID and secret stored in the entry. For that reason `--ema` cannot be combined with an ad-hoc target such as a bare URL.